After Claude has answered a greeting and the user asks a follow-up question, the next Messages API request needs both the answer and the question, in that order. If the response's `content` was `[{"type": "text", "text": "Hello!"}]`, the updated history looks like this:

```json
[
  {"role": "user", "content": "Hello, Claude"},
  {"role": "assistant", "content": [{"type": "text", "text": "Hello!"}]},
  {"role": "user", "content": "Can you describe LLMs to me?"}
]
```

The middle entry is the returned `content`, copied with no edits and given the `assistant` role. This list becomes the `messages` parameter of the next request.